To review who signed in to Claude, who was invited to the organization, or when a project was deleted, an administrator uses audit logs, and that feature requires an Enterprise organization. Claude makes audit logs available to Enterprise organizations and to no other kind. A team that wants this record of activity should first confirm that its organization is on the Enterprise plan.